People used to signing in to an Anthropic organization by email need a different route with Claude Models on Google Cloud (Anthropic managed), where an email address can't sign you in. First make sure you have suitable IAM access; among the three predefined roles, that means `roles/claude.admin` on the Google Cloud project. Then visit the Claude page of the Google Cloud console, where the button to click is **Open Claude Console**.